`System.Linq`, `System.Collections.Generic`, `System.Threading.Tasks` and `System.IO` are the namespaces that Anthropic C# SDK sample code for the Claude API may rely on without importing them, because the samples assume `ImplicitUsings`. A project made with `dotnet new console` has that setting on. If the `.csproj` contains no `<ImplicitUsings>enable</ImplicitUsings>` line, the developer adds whichever of these imports the code needs:

```csharp
using System.Linq;
using System.Collections.Generic;
using System.Threading.Tasks;
using System.IO;
```